**Is the dated header required?**

During code review, Tomasz notices a line containing a date in a colleague's script that fetches chat project activity. He asks whether the date picks the day being reported, and whether the line can be removed.

The line is the `anthropic-version` header on a call to the Claude API's Get Chat Project Usage endpoint. Anthropic's example request sends it with the value `2026-10-21`:

```bash
curl https://api.anthropic.com/v1/organizations/analytics/apps/chat/projects \
    -H 'anthropic-version: 2026-10-21' \
    -H "Authorization: Bearer $ANTHROPIC_API_KEY"
```

On this endpoint `anthropic-version` is an optional header, so the request does not have to include it. The day to report on is chosen separately, through the `date` query parameter in YYYY-MM-DD format. Tomasz also confirms the real requirements: an organization on a Claude Enterprise plan and an API key with the `read:analytics` scope.